One PHP request with no thinking configuration behaves differently as the model changes. Sent to Claude Opus 4.8 or 4.7, it involves no thinking. Claude Opus 5 applies adaptive thinking to it by default, and Sonnet 5.6, Opus 5.6 and Opus 5.5 always think. The omitted Anthropic PHP SDK argument is `thinking:`, and on those last four models adding `['type' => 'adaptive']` changes nothing.

```php
$message = $client->messages->create(
    model: 'claude-opus-5-6', // thinking on; 'claude-opus-4-8' would not think
    maxTokens: 16000,
    messages: [['role' => 'user', 'content' => 'Solve: 27 * 453']],
);
```